**A conversation about compaction during a Python SDK upgrade**

Two engineers are moving a research agent from 0.x to 1.x of the `anthropic` Python SDK. The agent uses `client.beta.messages.tool_runner()`.

*Priya:* Our runner passes `compaction_control={"enabled": True, "context_token_threshold": 100_000}`. Does that argument survive?

*Tomás:* It doesn't. That was client-side compaction, and 1.x removed it in favour of server-side compaction on the Claude API.

*Priya:* What do I send instead?

*Tomás:* Two things. Server-side compaction is a beta, so you name `compact-2026-01-12` in `betas`. You also add an edit of type `compact_20260112` to `context_management`, with a trigger of type `input_tokens`. Our old threshold becomes the trigger's value:

```python
runner = client.beta.messages.tool_runner(
    ...,
    betas=["compact-2026-01-12"],
    context_management={"edits": [{"type": "compact_20260112", "trigger": {"type": "input_tokens", "value": 100_000}}]},
)
```

*Priya:* The staging configuration uses a threshold of 20,000. Can I copy that over too?

*Tomás:* No. The API minimum for the trigger's `value` is 50,000, so raise it to 50,000 and mention the change in the upgrade notes. The production figure of 100,000 is above the floor and carries over as it is.

*Priya:* Our loop around the runner rebuilds `messages` itself, and it appends only part of each response.

*Tomás:* Change that now. When your loop rebuilds `messages`, it has to append the full `message.content` each time, and that includes the compaction blocks.